Half the lines in a florist's delivery-scheduling code are now null checks on values that the framework always supplies, and a renamed function kept its old name alive behind a toggle. The sole developer has been deleting this padding by hand after each agent run.

A few sentences in the prompt tell Claude Fable 5 where defensive code belongs, which matters most at higher effort settings:

```text
Don't add error handling, fallbacks, or validation for scenarios that cannot happen. Trust internal code and framework guarantees. Only validate at system boundaries (user input, external APIs). Don't use feature flags or backwards-compatibility shims when you can just change the code.
```

Validation is not banned. The customer's address form and the response from an outside mapping service are system boundaries and still get checked. Flags and shims are dropped only where a direct code change is possible.